**Worked example: counting real value changes to Security posture attestations in Python**

A team wants to know how often people switched an existing attestation on the Security posture page to a different value. The data comes from the Compliance API's Activity Feed, as `org_security_control_attestation_updated` activities already parsed into dictionaries.

Three `action` values describe saves. `attested` means that the control had no attestation, `renewed` means that the same value was saved again (including after a `lapsed` activity, the automatic end), and `changed` means that another value was saved. Counting `changed` looks sufficient, but there is one exception: on or before October 23, 2026 (UTC), a same-value save could also be recorded as `changed`. Those entries have a `created_at` on or before that day and matching `status` and `previous_status`.

```python
TYPE = "org_security_control_attestation_updated"

def normalized_action(activity):
    action = activity.get("action")
    old_same_value_save = (
        action == "changed"
        and activity["created_at"][:10] <= "2026-10-23"
        and activity.get("status") == activity.get("previous_status")
    )
    return "renewed" if old_same_value_save else action

def count_value_changes(activities):
    return sum(
        1 for a in activities
        if a.get("type") == TYPE and normalized_action(a) == "changed"
    )
```

Take two `changed` activities from October 21, 2026. One moves from `accepted_risk` to `completed` and counts. The other shows `control_failed` in both fields and does not. Those three strings are the values that both fields share.

The `.get()` calls matter because either field can be missing: `status` when the attestation was cleared, and `previous_status` when `action` is `attested`. They return `None` for an absent key and for a JSON `null`, which a parser should treat alike. The function also returns an undocumented `action` unchanged and never inspects fields it does not expect, as a forward-compatible consumer should.